**PowerShell syntax landing in the wrong shell**

Olga administers Windows machines and has Git Bash installed. She wrote a PowerShell one-liner for Claude Code to run after edits, and it fails because Git Bash is interpreting it.

A command hook, a shell command that Claude Code runs on an event, takes a `shell` field. `"bash"` means Git Bash on Windows and `sh` on macOS and Linux, and `"powershell"` means PowerShell. The default is `"bash"`, or `"powershell"` on Windows when Git Bash isn't installed. Olga's machine has Git Bash, so she chooses explicitly:

```json
{
  "type": "command",
  "shell": "powershell",
  "command": "Get-Date | Add-Content edits.log"
}
```

She doesn't need `CLAUDE_CODE_USE_POWERSHELL_TOOL`, because hooks spawn PowerShell directly. If she later adds an `args` list, the `shell` field is ignored, since the command is then spawned with no shell.